Token spending rose for a warehouse slotting planner on `claude-fable-5-1` soon after its developer silenced a recurring 400. Her code alters an earlier message on each turn, and she had told the Claude API to discard mismatched reasoning instead of refusing.

That setting is `prefix_mismatch_behavior: "drop_block"`, part of preserved thinking, which checks that history before a replayed `thinking` block is unchanged. Requests succeed, but dropping has costs. The prompt cache is invalidated from the first dropped block onward. Claude Fable 5.1 can spend more output tokens working out reasoning it can no longer read, and on every turn when something changes on every turn, as it does here. Output quality and latency can be affected too.

She should run evals on her own planning workload before relying on `"drop_block"`, and fix the code that keeps rewriting the message.